Porting Enterprise Frontier Safeguards (EFS) code for Claude Platform user profiles from one SDK language to another means adjusting capitalization. A Go or C# developer who marks a customer as eligible writes `PolicyAttestations`, while a Java or PHP developer writes `policyAttestations`; both correspond to `policy_attestations`, which a create request sends with the `platform-efs-attestation-2026-11-05` beta. Reading a marked customer's status in Go or C# uses `Programs.Efs.Status`, those languages' form of `programs.efs.status`.